**Schema proposal: the fields we keep for each EFS end customer**

*Scope.* Our service sends requests for end customers to Claude Models on Google Cloud (Google managed) under Enterprise Frontier Safeguards (EFS), which is in beta (Preview on Google Cloud). Onboarding touches three identifiers, and this proposal says where each one lives.

| ID | Prefix or example | Direction | Where we keep it |
| --- | --- | --- | --- |
| Eligibility list | `elst_` | Input to profile creation | Onboarding job |
| Default workspace | `wrkspc_01JwQvzr7rXLA5AGx3HKfFUJ` | Input to profile creation | Service configuration |
| User profile | `uprof_` | Output, reused on every request | End customer's row |

*Write path.* After matching the end customer against Anthropic's eligibility list, the job runs this Python SDK call. The `efs_edc_20261119` attestation of type `list` names the list, so the profile is created and marked eligible together, under the `platform-efs-attestation-2026-11-05` beta.

```python
client = anthropic.Anthropic()

profile = client.beta.user_profiles.create(
    name="Example Co",
    policy_attestations={
        "efs_edc_20261119": {
            "type": "list",
            "eligibility_list_id": "elst_011CZkZEw1jJdr7oATSiWoB2",
        },
    },
    workspace_id=workspace_id,
    betas=["platform-efs-attestation-2026-11-05"],
)

print(profile.id)
```

The job stores `profile.id` in the row. Traffic stays off until the profile's `programs.efs.status` is `active`.

*Read path.* The request handler loads the stored ID and passes it to an `AnthropicVertex` client:

```python
client = AnthropicVertex(project_id=project_id, region="us")

message = client.messages.create(
    model="claude-fable-5-2",
    max_tokens=256,
    messages=[{"role": "user", "content": "Hello"}],
    user_profile_id=profile_id,
)
```

From `user_profile_id`, the SDK sets `anthropic-user-profile-id`, the header that ties the request to one end customer.

*Constraint.* The row is the only origin of that value. Should we ever forward headers from end customers, the handler must overwrite `anthropic-user-profile-id` with the stored ID.